**The remaining variants of `paused_reason.error.error`**

`mcp_egress_blocked_error`, `organization_disabled_error`, `self_hosted_resources_unsupported_error` and `unknown_error` are four variants of `paused_reason.error.error` that are neither "archived" nor "not found" errors. The attribute is part of the `anthropic_beta_deployment` data source in the Anthropic Terraform provider, where it holds the failed run's error for a Claude Managed Agents deployment that is paused.

```text
paused_reason.error.error.mcp_egress_blocked_error
paused_reason.error.error.organization_disabled_error
paused_reason.error.error.self_hosted_resources_unsupported_error
paused_reason.error.error.unknown_error
```